A developer writing a wrapper script for a puppet-animation studio knows a single option of the sign-in command for the studio's self-hosted Claude Managed Agents server. She has started guessing at other option names to see whether any of them are accepted.

Guessing is unnecessary. Adding `-h` to the `cma-server-admin login` command lists its other flags. Like the login itself, the command runs from the top of the extracted archive.

The option she already knows is `-listen`, which matches the login to a redirect URI other than `http://127.0.0.1/callback`: `-listen localhost:0` for Microsoft Entra ID, or a value such as `-listen 127.0.0.1:8123` for a provider that requires a fixed port. For anything beyond that, she takes the names from the `-h` output. The plain login, `./cma-server-admin login https://cma.example.com`, opens the identity provider's sign-in page and writes the `ant` CLI profile `cma-server`.